The platform team at a company that sells a Claude-powered sales coaching app wants to extend its customers' safeguards to its own employees. Before approving, the procurement manager asks two things: how mature is the feature, and which paperwork governs it?

The feature is Enterprise Frontier Safeguards (EFS) on Claude Platform, and it is in beta. EFS is available under the company's agreement with Anthropic. Examples of that agreement include the Internal use only terms, the Commercial Terms of Service (https://www.anthropic.com/legal/commercial-terms), and the Service Specific Terms (https://www.anthropic.com/legal/service-specific-terms).

The team can therefore record EFS as a beta feature and point procurement to those agreements. For staff use, the company's internal organization, meaning the separate organization for employees' use of Claude, can get EFS under the same EFS terms.